Three engineers on Oluwaseun's platform team ask him how to hide instruction files from Claude. One wants only the top-level rules, one wants to drop all the old packages, and one is bothered by a single file.

All three need Claude Code's `claudeMdExcludes` setting, a list of paths or globs for `CLAUDE.md` files that should never load. Each case has its own pattern:

- `"**/packages/*/CLAUDE.md"` excludes every package's `CLAUDE.md` and keeps the root file.
- `"**/packages/legacy-*/**"` excludes every package whose name matches the glob, rules files included.
- `"/home/user/monorepo/legacy/CLAUDE.md"` excludes one specific file by its absolute path.

The second engineer, for example, writes:

```json
{
  "claudeMdExcludes": [
    "**/packages/legacy-*/**"
  ]
}
```

Patterns are matched against absolute paths, which is why the first two begin with `**/`.